A treasury analyst at a gaming studio holds wallets on Arbitrum, Base and Sui. All the addresses begin with `0x`, but the Sui ones are much longer, and she asks whether they will be rejected when she adds them to Tres Finance.

The tres-wallets-upload skill in the TRES Finance plugin for Claude Code applies a separate pattern to each group. For EVM chains (ETHEREUM, BNB, POLYGON, AVALANCHE_*, ARBITRUM, OPTIMISM, BASE, FANTOM, MOONBEAM and others), an address needs exactly 40 hexadecimal characters after the prefix. For SUI and APTOS, it needs 62 to 64.

```
EVM chains:   ^0x[0-9a-fA-F]{40}$
SUI, APTOS:   ^0x[0-9a-fA-F]{62,64}$
```

Her longer addresses pass as long as their rows name SUI and fit that pattern. The skill applies these format rules to on-chain wallets only and skips them for exchange accounts.